No closed file gets written when Anthropic looks in your Case bucket and finds no valid Safety Case file to update. This follows from how Enterprise Frontier Safeguards (beta) handles these investigation requests: Anthropic changes the existing file where it sits, at closing among other times. Editing and moving the file are ruled out regardless of status. Deleting it is ruled out for as long as `status.type` reads `open`.